At a small consultancy that updates old software for clients, the staff have never agreed on where to write code. Priya uses Visual Studio Code, Marek prefers a JetBrains IDE, and Ola has used Neovim for years and will not give it up. Their director wants one AI coding tool without ordering anyone to switch.

According to Anthropic's Code Modernization Playbook, solutions like Claude Code provide integration with popular development environments including Visual Studio Code, JetBrains IDEs and Neovim. All three of the consultancy's editors appear in that list. The playbook makes this point under flexible deployment, one of the capabilities it tells organizations to assess in an agentic coding solution, because enterprise development teams require flexibility in how and where their tools run.